One bicycle-repair platform, two features, two opposite bugs. The chat feature runs Claude Fable 5.1 with minimal thinking and sometimes answers torque questions without consulting the parts database. The manual generator runs with maximal thinking, takes a long time, and occasionally stops before the manual is complete.

Both trace back to effort, the setting that trades intelligence against latency and cost, and each end of its range has a side effect. At `low`, Claude Fable 5.1 calls search and retrieval tools less often and may answer from memory. At `xhigh` and `max`, it can think for longer before writing a long deliverable, which can be slow or run into `max_tokens`. For the manuals, leave room for the output. For the chat, check in evals whether lookups happen, and compare other levels, starting from the default of `high`.